Tax season is back, and a bookkeeping app's developer hopes to revive last spring's connection between a receipt-sorting agent and an in-house MCP server. The old entry still shows up in the Claude Console, which looks encouraging.

The entry is an archived MCP tunnel. MCP tunnels, in research preview on Claude Platform, route traffic to MCP servers in a private network, and archived ones remain visible when the MCP tunnels list is filtered by **Archived** or **All**. Being listed does not make the tunnel usable. Archiving is permanent, and this tunnel stopped accepting connections the moment it was archived.

To reach the server again, an organization admin clicks **New tunnel** on the MCP tunnels page and names it; a domain is assigned automatically. The new tunnel needs an active CA certificate and a running tunnel stack before traffic flows.